Looking at a price sheet, the co-founder of a home-renovation planner proposes running the whole app on the cheapest model. The app writes multi-week project plans, and it also labels incoming messages as "urgent" or "routine".

The gap on the Claude API is large. Per 1M tokens:

| Model | Input | Output |
|---|---|---|
| `claude-haiku-5-5` | $0.10 | $0.50 |
| `claude-sonnet-5-6` | $2.00 | $10.00 |
| `claude-opus-5-6` | $4.00 | $20.00 |

That puts `claude-haiku-5-5` at one twentieth of the Sonnet price and one fortieth of the Opus price. It is still not a general default: it should be chosen only for simple, speed-critical tasks. The urgent-or-routine label is such a task. The project plans belong on `claude-opus-5-6`, the default for most tasks, or on `claude-sonnet-5-6` if they grow into a high-volume production workload.